A set of 52 checks, each scored Pass, Evaluate or Fail, makes up the full Google Ads audit that Markifact's plugin for Claude can run. Account settings are among the areas that the checks cover, and the audit is carried out through Markifact. When a user asks to audit a Google Ads account, the skill intended for the request is `google-ads-audit`, part of Google Ads by Markifact.